# Multi-Step Workflows with the Zoom Chatbot API

Anthropic's knowledge-work-plugins repository on GitHub includes a partner-built Zoom plugin, a Claude plugin for planning, building and debugging Zoom integrations. Among its skills is team-chat, whose example file `partner-built/zoom-plugin/skills/team-chat/examples/multi-step-workflows.md` describes how to carry a user through a task in several stages with the Zoom Chatbot API.

The pattern is a loop built from cards, which are messages that carry buttons. The bot begins by sending a card with buttons, and this card is step 1. When the user clicks a button, the application does two things: it updates the stored state, meaning the saved record of where the workflow stands, and it responds with the step 2 card. The same cycle of click, state update and next card repeats until the workflow reaches completion.

Two pitfalls accompany the pattern in the team-chat skill. The first concerns webhooks, the notifications that a service sends to an application when an event occurs. According to the skill, webhooks can be delivered more than once, and its advice is to "de-dupe by event ID if available." De-duplicating means recognizing a repeated delivery and handling the event only once. The advice is conditional: the event ID serves as the key when one is available.

The second pitfall concerns logging. The skill's wording is "Avoid storing PII in logs," where PII stands for personally identifiable information.